Running `gcloud auth application-default print-access-token` produces the credential for listing Managed Agents sessions through `claude.googleapis.com`. The token follows the word `Bearer` in the `Authorization` header, the position that `$ANTHROPIC_API_KEY` fills in a request to `api.anthropic.com`.

```bash
-H "Authorization: Bearer $(gcloud auth application-default print-access-token)"
```

This header is how the Claude API's beta List Sessions endpoint is authenticated on Google Cloud (Anthropic managed).